# Agents, environments and sessions in Claude Managed Agents

The Claude Managed Agents API divides a run among three resources. An *agent* is a reusable configuration of model, system prompt and tools. An *environment* is a container template that covers packages and networking. A *session* binds one agent to one environment, mounts any files the agent needs, and produces an event stream.

The three have different lifetimes. You create the agent and the environment once and reuse them across many sessions, while every session is a single self-contained run. In the Python SDK all three live under `client.beta`:

```python
from anthropic import Anthropic

client = Anthropic()

agent = client.beta.agents.create(
    name="cookbook-iterate",
    model="claude-sonnet-5-5",
    system="You are a debugging agent. Your job is to make failing tests pass.",
    tools=[
        {
            "type": "agent_toolset_20260401",
            "default_config": {
                "enabled": True,
                "permission_policy": {"type": "always_allow"},
            },
        }
    ],
)

env = client.beta.environments.create(
    name="cookbook-iterate-env",
    config={"type": "cloud", "networking": {"type": "limited"}},
)

session = client.beta.sessions.create(
    environment_id=env.id,
    agent={"type": "agent", "id": agent.id, "version": agent.version},
    resources=[
        {"type": "file", "file_id": calc_file.id, "mount_path": "calc.py"},
    ],
    title="Get the tests green",
)
```

Here `calc_file` is a file object returned by an earlier Files API upload. The model, `claude-sonnet-5-5`, is the default in the Claude Cookbook tutorial of April 8, 2026. `agents.create` also accepts an optional `metadata` dict, which that tutorial uses to label where the agent came from.

In the environment config, `"type": "cloud"` selects Anthropic's hosted sandbox. Limited networking blocks arbitrary outbound traffic, which fits a job such as fixing local tests that never has to reach the network.

The session call refers to its two partners in different ways. The environment is passed as a plain `environment_id`, and the agent is passed as an object that carries both `id` and `version`. Creating the session mounts the listed files and starts a fresh container.